"Generic" and "descriptive" are the first two bars in the knockout table of the ip-legal `/clearance` skill, Anthropic's first-pass trademark triage in the claude-for-legal repository. According to that table, a mark is generic when the term is the category itself, as with "Soap" for soap, and it is flagged when the mark names what the thing is. A mark is descriptive when it directly describes a feature, function, quality or ingredient; the flag goes up when a consumer reads it and knows what the product does without imagination.